**Q: I believe I can give the TRES matching skill something vague, like a vendor name and a rough week, in place of an exact bill ID. True?**

True. The `tres-invoice-bill-matching` skill in the TRES Finance plugin for Claude Code accepts loosely worded references to invoices and bills. Its own examples are "INV-123", "Bill 9988" and "the bill for Acme last week". According to the skill, these are handled by the `freeText` filter on two TRES queries, `erpInvoices` and `erpBills`, which cover the invoices and bills from the connected ERP accounting system. You do not need the numeric internal ID to get the lookup going.